**Check prompts and tool calls** is an Inference hooks setting for Claude Enterprise organizations, and it is on by default. Two hook events depend on it: `prompt`, which fires before inference starts, and `tool_call`, which fires before the tool calls in Claude's response run. For `tool_call` the setting is necessary but not sufficient, because **Validate tool calls** must be on too. When `tool_call` does fire, the organization's AI security server returns one allow or deny verdict for all the tool calls in that response.